**Where do I configure the summarizer?**

*I've been hunting for an account setting or some nested option that picks the model and thinking behavior for compaction. Can't find it.*

The configuration is the request you're already sending. For on-demand compaction on the Claude API (beta, header `compact-2026-09-04`), the summarization call runs with four things taken from the compaction request: its model, its system prompt, its tools and its thinking settings. A request that names `claude-opus-5-6` gets a summary produced by `claude-opus-5-6`. The `compaction` parameter itself is simply `{"type": "summarize"}`. Keep the system prompt and tools identical to those in the rest of the conversation, and choose a model that supports on-demand compaction. The tools are only read during this call and never executed, and any thinking counts against the request's `max_tokens`.